`getVideoStatus().isOn`, read from a user's video pipe, is the condition that gates video subscription in the Zoom Video SDK for Windows. In the pattern that the Zoom plugin in Anthropic's knowledge-work-plugins repository marks as correct, the app loops over the user list inside `onUserVideoStatusChanged` and subscribes a window handle (`hwnd`) to a user's canvas only when that flag is true.

```cpp
void onUserVideoStatusChanged(..., userList) {
    for (auto user : userList) {
        if (user->GetVideoPipe()->getVideoStatus().isOn) {
            user->GetVideoCanvas()->subscribeWithView(hwnd, ...);  // Works!
        }
    }
}
```